In the Claude Platform command-line tool `ant`, the environment variable `ANTHROPIC_API_KEY` is one of the supported credential sources. When it holds a key, the CLI reads that key, which makes it an alternative to the browser-based OAuth sign-in started by `ant auth login`. Keys look like `sk-ant-api03-...` and come from the Claude Console at https://platform.claude.com/keys/api-keys.

```bash
export ANTHROPIC_API_KEY=sk-ant-api03-...
ant models list
```